**Incident Review: Three Faults in a Report-Writing Agent, Fixed Without Leaving the Tool Runner**

**Background.** A report generator uses custom tools on the Claude Messages API through the SDK tool runner (beta), the helper that runs the tool-use loop automatically. One overnight job failed, and the first proposal was to replace the runner with a hand-written loop "to get control back."

**What went wrong.**

1. A database tool returned a connection error, and the job kept going on bad data.
2. One turn was cut off because `max_tokens` was too low.
3. Nothing capped the number of loop iterations.

**Why the rewrite was rejected.** The runner is open to intervention. Every iteration yields the assistant message before any tool executes, and SDK helpers let the calling code act at that point. These are library features and not separate API parameters. Each fault had a matching hook.

**Fixes.**

- *Tool errors.* The job now examines each result before it returns to Claude, using the SDK's helper (`generate_tool_call_response()` or `generateToolResponse()`). On a connection error it stops early. Handling the error in our own code is the other option that the hook allows.
- *Truncation.* The runner permits per-turn retries and parameter changes, so a truncated turn is re-run with a higher `max_tokens`.
- *Unbounded looping.* `max_iterations` now bounds the entire loop.

**One improvement beyond the faults.** A tool result can also be changed before it goes back. The job now transforms raw query output into a shorter form, and it adds `cache_control` to a large lookup result for prompt caching.

**When to revisit.** A future need for human-in-the-loop approval, custom logging, conditional execution or async tools would justify a manual loop.